If someone reports that your Claude Code session link won't open, ask three questions. Are they signed in to claude.ai? If you shared with **Team**, the option on Enterprise and Team plans, do they belong to your organization? Is the session currently set to **Private**? A signed-out recipient, an outsider on a **Team** link, and a **Private** session each keep the link closed, and all three come down to the session's visibility rules.